**Q: If the overnight report in Claude for Manufacturing runs on a schedule, how does it know which dashboard to update instead of making a new one?**

It searches for the dashboard on every run. The morning-plant-pulse skill, which produces the overnight production report, tells Claude to look in two places in a fixed order. The first is the `## Dashboards` line on the Open work page, where the URL was written when the dashboard was created. The second is an `Artifact` `list` call, matching the exact title "<Site>: Operations Command Center". Only when both lookups find nothing does the run create a dashboard. The search cannot be skipped on later nights, because a scheduled run starts with no memory of earlier runs.